The `name` of a Workload Identity Federation (WIF) resource on Claude Platform, whether a service account, a federation issuer or a federation rule, must match the pattern `^[a-z0-9-]+$`. Its length can run from 1 to 255 characters. It must also be unique within the organization for that resource type. Names such as `inference-worker`, `github-actions` and `gha-deploy` fit the pattern.